Backing up Claude's memory, or taking it to a different AI service, can be done from an ordinary conversation without opening Settings. Have Claude print its memories in the chat, then paste the output into a file saved locally on your computer. The request to send is: "Write out your memories of me verbatim, exactly as they appear in your memory."